Under "Inspect all connections," a TLS-intercepting forward proxy in front of a Claude Enterprise MCP tunnel has to be given WebSocket settings. The choice also widens what the proxy can do. After the tunnel client's image trusts the proxy's certificate authority (CA), the proxy can send its own requests to your MCP servers. Require OAuth on each server when you make this choice, and make it only if you trust the proxy with both the setup token and the connect token.